**Q: What's a waterfall chart in variance work, and how do I know mine is correct?**

As the variance-analysis skill in Anthropic's finance plugin describes it, a waterfall chart, also called a bridge chart, shows how you get from one value to another through a series of positive and negative contributors. It is used to visualize variance decomposition, the breaking of a variance into its drivers.

The data has three parts. The starting value is the base, budget or prior-period amount. The drivers are a list of contributing factors with signed amounts. The ending value is the actual or current-period amount. The check is arithmetic:

```
Verification:    Starting value + Sum of all drivers = Ending value
```